The effort parameter, `output_config.effort` on Claude API models that expose it, is the control for shortening a model's reasoning. It scales thinking and tool-call depth without changing the model. `max_tokens` does not do this job, because it only cuts a response off at a cap. On models where thinking is always on, effort is the main control over thinking spend.